Step 3 through the Admin API connects a platform's bucket for Enterprise Frontier Safeguards (EFS) on Claude Platform by following the customer-owned storage steps with two specific settings. In **Register the bucket**, the request goes out with no user profile ID. In **Create and validate your key**, which matters only to a company using an optional customer-managed key, the work ends before the attach step, so the key is created and validated but left unattached for now.